A new hire on a construction-estimating product is documenting its `claude-opus-5-5` agent. The setup names both the team's packaged spreadsheet know-how and three outside services, and he has assumed that everything is fetched over the network the same way.

In the Agent Skills architecture, the agent configuration has three parts: the core system prompt, the equipped Skills (for example `xlsx`, `pdf` or `bigquery`), and the equipped MCP servers. Skills and MCP servers are configured side by side, but they live in different places.

A Skill is a directory of instructions, code and reference material, and its contents sit in the file system of the agent's virtual machine, which has Bash, Python and Node.js. Claude reads those files and runs scripts there with bash. The equipped MCP servers connect to remote MCP servers elsewhere on the internet, outside that virtual machine.